Lars keeps his whole `~/.claude` folder in git as part of his dotfiles. He installs a Claude Code plugin distributed through npm and is surprised that its version reads `unknown`, since he expected at least a commit from his own repository.

`unknown` is the expected value here. In a marketplace added by source, when neither the plugin's manifest nor its marketplace entry sets `version`, Claude Code assigns `unknown` in two cases: an `npm` source, and a local directory when neither the plugin directory nor its marketplace is a git repository.

Lars's dotfiles repository doesn't change the result, because Claude Code doesn't take a version from a repository that encloses the install path, such as a git-managed `~/.claude`. To get a meaningful value, the plugin's author sets `version` in the manifest, or the marketplace entry sets it.